A classic branch protection rule on a release branch is not enough to make pull request reviews use that branch's own review instructions. Outside the default branch, only a qualifying ruleset is accepted as protection, while the default branch qualifies with a ruleset or with a classic rule. Code Review in Claude Code applies this distinction when it decides which copy of `REVIEW.md`, its review-only instruction file, to read and which files to take from it.